A soft invitation to connect or respond is how a LinkedIn outreach message should end. Two things precede it: a personal acknowledgment, which says what the sender noticed about the recipient, and a single brief sentence giving the reason for reaching out. This three-part order is the LinkedIn message structure in the formats guide of the compose-outreach skill, which the Common Room plugin provides within Anthropic's knowledge-work-plugins GitHub repository.